News of a newly created workflow run reaches a client on the session's stream in the Claude Managed Agents beta, provided the session's agent has dynamic workflows turned on. The announcement gives the run's `name`, its `description`, its declared `phases` and its `workflow_run_id` (Java: `workflowRunId`; PHP: `workflowRunID`; C#, Go: `WorkflowRunID`). The client can expect a status event afterward, except that after an interrupt it might not come. The announcing event is `workflow_run.created`.